Uncertain and low-severity findings can be drawn out of Claude Opus 4.8 by telling it that importance and confidence will be judged elsewhere. A team with a one-step review harness can still say so, because the wording is usable without a real second step behind it. The recommended code-review language begins this way:

```text
Report every issue you find, including ones you are uncertain about or consider low-severity. Do not filter for importance or confidence at this stage - a separate verification step will do that.
```